**Q: My one-off `query()` call in the Claude Agent SDK gave me a result message and then blew up with "Reached maximum number of turns". Did I do something wrong?**

No, the raise is intentional. When a single-shot `query()` call ends on an error result, it first yields the final result message and then raises an error that includes the failure text, such as `Reached maximum number of turns`. The underlying Claude Code process also exits with a nonzero code.

Since the result message arrives before the error, you can handle it inside your loop as usual. If your code needs to keep going afterwards, wrap the loop over `query()` in a try block.